On 409 Conflict, the Compliance API is reporting a clash between the request, such as a delete, and the state that the resource is in now. The status is not one to retry as is. Resolve the conflict first, and only then send the request again. Detaching child resources is one example of resolving it.